# Decision Guide: Changing How Legal-Clinic Skills Behave

A supervising attorney using the legal-clinic plugin from Anthropic's claude-for-legal repository can tune student-facing skills through practice-area guides, markdown files written by `/legal-clinic:build-guide`. The right move depends on the goal.

**To revise an existing guide,** edit the file directly or re-run `/legal-clinic:build-guide` for the section in question. Student-facing skills consult the guide before they produce output, and students see the revision the next time they run a clinic command for that practice area.

**To cover a second practice area,** build another guide. A supervisor can keep multiple guides, one per practice area.

**To change supervision style, jurisdiction or the clinic's practice areas,** use a different command. These are plugin-wide settings, and `build-guide` does not configure the plugin globally:

```
/legal-clinic:cold-start-interview
```

**To see what a student will experience,** accept the test run that `build-guide` offers after writing the guide. It uses `/legal-clinic:draft` with a sample client letter under the configured pedagogy posture, meaning the `assist`, `guide` or `teach` setting that divides work between skill and student. If the supervisor agrees, the skill directs Claude to simulate the drafting skill reading the new guide and to walk through one complete cycle.

**To get a document for a client,** look elsewhere. The `build-guide` skill does not author student work product, and the guide it writes is configuration for the supervisor.

**To drop the AI-assisted header, the confidence flags or the verification prompts from a student skill,** a guide is no help. The `build-guide` skill calls these shared-guardrail baselines and says a guide "changes posture, not guardrails."